**Worked example: matching call transcripts to spare parts with the Claude API**

An appliance retailer wants customers to upload a repair-call transcript and see which spare parts fit. The goal is a non-promptable offering, meaning one where the product enforces limits on what customers send, see, or both.

**Step 1: decide what Claude returns.** The retailer uses structured outputs, the feature that has Claude respond according to a schema. Claude returns product IDs only. The retailer's code looks each ID up and shows the catalog's name and photo.

**Step 2: reject the "notes" field.** A designer suggests an open text field for extra remarks. Such a field isn't a limit, so it stays out of the schema.

**Step 3: consider sentence replies.** Had the retailer wanted written explanations, the guardrail would differ: Claude answers only from the retailer's own manuals, and each reply is checked against them with citations before display. Citations and structured outputs can't be combined in one request, so this request keeps structured outputs alone.

**Step 4: check the key setup.** A customer-managed key turns off or changes some features, and structured outputs with some models are among them. If the retailer uses one, it checks what the key affects, because the whole output limit rests on that feature.

**Step 5: distrust the transcript.** Transcripts can carry hidden instructions, as can files and web pages. The retailer follows Anthropic's guidance on indirect prompt injection, the name for this attack, and connects only the parts catalog. Order history and email tools aren't needed for matching, so they stay disconnected.